Lena, a support analyst at a travel company, has to confirm what a particular edition of a skill is called. She has a terminal and an Anthropic API key, and she does not want to set up a whole project for a single lookup.

One curl command to the Get Skill Version endpoint of the Claude API's beta Skills API is enough:

```bash
curl https://api.anthropic.com/v1/skills/$SKILL_ID/versions/$VERSION \
    -H 'anthropic-version: 2026-10-21' \
    -H "Authorization: Bearer $ANTHROPIC_API_KEY"
```

She sets `SKILL_ID` to the skill's unique identifier and `VERSION` to a version ID, or to `latest` for the most recent version. `ANTHROPIC_API_KEY` holds her key, which travels as a bearer token in the `Authorization` header. A successful call returns a `BetaSkillVersion` object, and the example response includes the `name` field she is after.